Before a demo, the maker of a garden-planning assistant on Claude Managed Agents starts sketching a small internal page: it would show a running session and offer two buttons, one to approve and one to refuse whatever action the agent asks to take.

That page does not need building. Anthropic's `ant` CLI ships an interactive session viewer under a beta subcommand:

```
ant beta:sessions connect
```

The viewer has keybindings, and it presents a prompt to allow or deny tool calls, which is the job the two buttons were meant to do. For the demo, adding the `--web` flag provides a local viewer instead. That local viewer comes with its own rules about its URL and its lifetime, so the developer should read those rules on platform.claude.com before planning the demo around it.